**Q: I'm new to accounting and my manager asked me to work out why our ledger cash balance doesn't match the bank. We have the Finance plugin for Claude. Is there something in it for this?**

There is. Run this command:

```
/reconciliation
```

In the Finance plugin for Claude, `/reconciliation` compares GL (general ledger) balances to subledger, bank or third-party balances and identifies reconciling items, which are the items that account for the difference between the two balances. Your case is the bank comparison: the ledger's cash balance on one side and the bank's balance on the other. Have a qualified financial professional review the output before it is used in reporting or filings.